Restarting the app, waiting an hour and retrying: a developer of a bakery pre-order assistant on Azure App Service has tried all of it to get a shorter-lived Microsoft token, and the Claude API login still returns `401` with `Authentication failed`.

Azure issues managed identity tokens with up to 24 hours between `iat` and `exp`, caches them, and offers no forced early refresh. In Workload Identity Federation (WIF), the Anthropic federation issuer caps the accepted lifetime through `max_jwt_lifetime_seconds`. Its 1-hour default is too short for such tokens, and so is the `7500` set by the **Connect workload** wizard, which has no field for it during creation.

Edit the issuer on the **Issuers** tab of the Claude Console's Workload identity page, or through the Admin API:

```json
"max_jwt_lifetime_seconds": 86400
```

A leaked Entra token stays exchangeable longer at this setting; if one leaks, disable the federation rule.